**Should I pass Claude timeouts as milliseconds in an int, like my old HTTP wrapper did? And where do they go in the Java SDK?**

Use `java.time.Duration` values instead, at either of two levels. To set the default for all method calls in the Anthropic Java SDK, put the timeout on the client builder. To set it for a single call, pass `RequestOptions` (from `com.anthropic.core`) as the second argument of `create`.

```java
import com.anthropic.client.AnthropicClient;
import com.anthropic.client.okhttp.AnthropicOkHttpClient;
import com.anthropic.core.RequestOptions;
import com.anthropic.models.messages.Message;
import java.time.Duration;

// Default for all method calls
AnthropicClient client = AnthropicOkHttpClient.builder()
    .fromEnv()
    .timeout(Duration.ofSeconds(30))
    .build();

// One call only
Message message = client
    .messages()
    .create(params, RequestOptions.builder()
        .timeout(Duration.ofSeconds(30))
        .build());
```

Here `params` is your `MessageCreateParams` instance. Without either setting, non-streaming requests time out after 10 minutes. Keep in mind that a whole-request timeout like this one also ends any stream that runs longer than the duration.